**The weekly memo run in the Research Desk workshop**

The weekly memo run is the scheduled job in Anthropic's Research Desk workshop, a Claude Managed Agents exercise in the anthropics/cwc-workshops repository. It does three things. First it checks the watchlist for SEC filings newer than the notes the desk already holds. Next it refreshes the memory store, the desk's shared long-term knowledge, for anything new. Finally it writes a weekly memo to `/memos/`. Participants read the memo in the console's **Memory** tab, where the **History** view lists every note written by every analyst across every run.